**Letting a class describe a Claude tool in Java**

A tool definition for the Claude API needs a name and parameters, and the Anthropic Java SDK can work out both automatically from code structure. Fields supply the parameters, while the snake case form of the class name supplies the tool name. One placement rule applies: non-static inner classes are ruled out, since Jackson Databind (`com.fasterxml.jackson.databind`), which turns tool inputs into instances, cannot create them. Declare the tool class at top level or mark a nested one `static`.

```java
// Tool name: get_weather; parameter: location
static class GetWeather {
    public String location;
}
```